**Q: A vendor sent me a URL for their connector, but I searched the Claude Connectors Directory and it isn't there. Do I have to wait until they get listed?**

No waiting is needed. The Connectors Directory is a catalog, and being listed in it is optional for developers. Directory connectors and custom connectors (the ones you add yourself) are built on the same technology, so having the connector's URL is enough to add it to Claude as a custom connector. That works whether or not the connector also appears in the directory.

Keep in mind that Anthropic hasn't reviewed a Custom connector and doesn't run a third party's servers, so add the URL only if you trust the vendor.